**Safety data bucket timing and repeated 503s on Claude Platform on AWS**

The safety data bucket matters when a Safety Cases API message read (a request to read a flagged message) keeps returning 503 on Claude Platform on AWS. A message sent before the workspace started using that bucket can go on producing the error. When a flagged message remains unreadable, turn to another route of investigation, such as the message's Transcript or your own logs.